**I passed `"cost_code"` when trying to register a new allowed code for our project tags. Is the name what that call wants?**

That call wants the tag key's ID, which starts with `tkey_`. In the Python SDK, using the Admin API beta for Claude Enterprise:

```python
import anthropic

client = anthropic.Anthropic()

client.beta.organization.apps.project_tag_keys.values.create(
    "tkey_011CApj74oBi3YEPAowfXi4W",
    value="CC-4410",
)
```

This adds `CC-4410` to the list kept by that tag key, the category you report on. You need it when the key accepts only listed values and yours is absent. The ID appears in the `id` field when you list tag keys. One caution: tag key names and values are visible to everyone in your organization, so leave sensitive information out of both.